One bucket, one encryption key and seven IAM roles make up the Amazon S3 storage that a customer holds for Claude's Enterprise Frontier Safeguards (EFS). Retained data, transcripts and review files all go into that bucket, which the KMS key encrypts. A reviewer who reads the Terraform version of this setup in Anthropic's documentation will find this line:

```hcl
anthropic_aws_organization_id = "o-xxxxxxxxxx"
```

That value is a stand-in for Anthropic's real AWS organization ID, which marks the text as a reading copy that nobody should deploy. Get the deployable `customer-bucket-setup.tf` from the Claude Console.